**Sending a Linear personal API key**

*Q: I made a personal API key in Linear. I just put it in the header as `Authorization: Bearer <key>` like most APIs, right?*

No. The API reference in the linear-api skill, part of the Linear plugin in the anthropics/claude-tag-plugins GitHub repository, says a personal API key is sent bare, with no "Bearer" prefix. The prefix belongs to OAuth2 tokens, which use `Authorization: Bearer <token>`. Requests go to the Linear GraphQL API's single endpoint, `POST https://api.linear.app/graphql`, with a JSON content type. For a personal key the headers look like this:

```
Authorization: ${LINEAR_API_KEY}
Content-Type: application/json
```